**Is Claude Managed Agents HIPAA eligible? And if the product as a whole isn't, would limiting the agent to just the built-in file tools get around that?**

No on both counts. Claude Managed Agents, which is in beta, is not eligible for HIPAA, and that status extends to all Managed Agents sub-features. The agent toolset, the built-in tools that include `read`, `write`, `edit` and `bash`, is one of them, so enabling only a few tools leaves eligibility unchanged. You may have seen that zero data retention (ZDR) has an exception for self-hosted Managed Agents under Legacy ZDR. That exception concerns ZDR alone, and the HIPAA status lists none.